Before sketching a bot for her school's staff chat, an operations coordinator wants to know what kinds of pieces a Zoom chat message can be assembled from, so that she can brief the developer sensibly.

The message card reference in the partner-built Zoom plugin, kept in Anthropic's knowledge-work-plugins repository, sorts Zoom Team Chat components into four categories. A component is one entry in a message's `body` array, named by its `type`.

- Text: `message`, `header` and `styled_text`.
- Interactive: `actions` (buttons), `dropdown` and `form_field`.
- Layout: `section`, `fields` and `divider`.
- Media: `attachments`, an image with an optional link.

With that list she can describe a staff notice as a `message` for the wording, `fields` for the date and room, and `actions` for buttons that teachers can click.